The Excel performance dashboard that Claude built in Claude Academy's campaign analysis example had three parts. Campaign Overview listed ROI (return on investment), CPA (cost per acquisition) and conversion rate by campaign, with conditional formatting that highlighted top and bottom performers. Channel Analysis broke performance down by channel and included cross-channel attribution insights. Budget Optimization Model held reallocation recommendations along with their projected impact.